Chatbase goes beyond simple chat by integrating with business systems through APIs, which lets its AI agents take direct actions. With the Stripe integration, an agent can check order status, check invoices and process refunds. Human oversight is available as an option for sensitive operations, according to Anthropic's case study on the Claude-powered support platform.